"Prompting Claude Opus 5.6" is Anthropic's model-specific prompting guide for Claude Opus 5.6, written as a comparison with Claude Opus 5.5. It covers five differences: effort, research and long agent tasks, progress updates, the detail and length of written work, and safeguard refusals. Read it first when prompting Claude Opus 5.6, then the general prompting techniques.